Not every entry in a Claude API `tools` array is configurable in the same way, so the tool's type should be checked before a setting is added. An `mcp_toolset` entry, for instance, can't use strict validation or caller restrictions, and the computer use and browser use toolsets can't hold sample inputs. The settings in question govern how a tool is loaded, who may call it and how its inputs are validated. They are called tool definition properties, all are optional, and there are six: `strict`, `allowed_callers`, `input_examples`, `defer_loading`, `cache_control` and `eager_input_streaming`.